Tana's connection to Claude supports writing as well as reading. With Tana connected, a user can add new items to their team's knowledge graph in Tana, the team's connected store of knowledge, without leaving Claude. Tana's listing in the Claude marketplace adds a claim about the result: "Everything stays connected, searchable, and ready for the next conversation, whether human or AI."